**Q: I'm writing admin tooling in Java and want to work with connectors and our IP allowlist from code. Which release of Anthropic's SDK do I need?**

Use version 3.19.0 of the Anthropic Java SDK, released on 2026-12-09, or a later one. It added three connector resources to the Admin API: Connectors, Connector Requests and Connector Request Blocks.

For the IP allowlist, that release added support for two operations, reading the list and replacing it.

Version 3.19.0 also added endpoints for Claude Tag Bundle repositories and plugins, in case your tooling covers those as well. All of these shipped together, so one upgrade to 3.19.0 gives you the connector resources, the allowlist support and the Claude Tag Bundle endpoints.